**Q: I'm about to ship a Linux app on Zoom's Video SDK. I assume I should double-check the SDK names against the docs rather than trust what I wrote earlier. Right?**

Yes. The Video SDK Linux preflight runbook in the partner-built Zoom plugin (in Anthropic's knowledge-work-plugins repository) warns that "SDK/API names can drift by version" and says to validate current names against the docs or raw-docs before release.

It lists where to check. The official docs are:

- https://developers.zoom.us/docs/video-sdk/linux/
- https://marketplacefront.zoom.us/sdk/custom/linux/

The raw docs paths it gives in the repo are:

- `raw-docs/developers.zoom.us/docs/video-sdk/linux/`
- `raw-docs/marketplacefront.zoom.us/sdk/video-sdk/linux/`

A name that was correct for one SDK version may differ in another, which is why the check belongs before release.